**The script worked on Friday and is refused on Monday**

A researcher at an agricultural lab ran his Python script against Claude in Amazon Bedrock on Friday without trouble. On Monday, with nothing changed, AWS refuses the request. He starts hunting for a permanent key to paste into the file.

An expired sign-in is the first thing to check. He signs in through IAM Identity Center, AWS's sign-in service, and the AWS CLI holds credentials: short-lived keys that prove to AWS who he is. When they expire, he gets new ones with the same command he used the first time:

```bash
aws sso login
```

His browser opens, and he finishes signing in there. The terminal prints a line that starts "Successfully logged into Start URL". The CLI now holds fresh credentials, and he runs the script again. The command relies on the profile he set up earlier with `aws configure sso`.